Data Freshness is a section of the template that the data-context-extractor skill, in Anthropic's data plugin (anthropics/knowledge-work-plugins), uses for generating company data analysis skills. It contains a table with the columns Table, Update Frequency and Typical Lag, with one row per table. It also supplies a query pattern for checking how fresh a table's data is:

```sql
SELECT MAX([DATE_COLUMN]) as latest_data FROM [TABLE]
```